The Safety Cases API on Claude Models on Google Cloud (Anthropic managed), in beta, is addressed by taking the base URL without the workspace and appending the API's path, for example `/v1/compliance/review/cases`. Authentication uses Google Cloud credentials. The caller also needs the IAM permissions for Safety Cases, which come with `roles/claude.admin`. Every workspace is covered by those permissions, so limit who receives them. The Compliance API has to be on first.